`text_editor_20241022` was the first version of Claude's text editor tool. It was released on October 22, 2024, with Claude Sonnet 3.5, a model that has since been retired. This version let Claude view, create and edit files through five commands: `view`, `create`, `str_replace`, `insert` and `undo_edit`. The last of these, `undo_edit`, was later removed in `text_editor_20250429`, the release for Claude 4.